**One attachment that covers a whole workspace's channels**

This entry gives a Bundle's access to a Slack workspace and also to the channels in it:

```json
{
  "type": "slack_workspace",
  "id": "btgt_011CZkZuMc3dVk7xQpGw9StZ1CZkZxRe6gTk9uNyVs4adJ",
  "slack_workspace_id": "slws_011CZkZnWa7xPc3uJfZe5LgT",
  "created_at": "2026-09-12T08:17:02Z"
}
```

An attachment to a single channel looks alike, except that `type` is `slack_channel` and `slack_channel_id` holds an `slch_` ID. Both forms are Bundle targets in the Claude Tag API, the beta for Claude Enterprise organizations, where a Bundle is a named set of access such as connectors and repositories.